The review-issue command in anthropics/claude-cookbooks finishes, once the user has approved, by acting through the GitHub CLI (`gh`). In each call `$ARGUMENTS` is the issue number and `--repo` names the repository. In order, the calls below post a comment, add labels, close the issue as not planned, and close it with a comment instead:

```bash
gh issue comment $ARGUMENTS --repo anthropics/claude-cookbooks --body "YOUR_RESPONSE"
gh issue edit $ARGUMENTS --repo anthropics/claude-cookbooks --add-label "label1,label2"
gh issue close $ARGUMENTS --repo anthropics/claude-cookbooks --reason "not planned"
gh issue close $ARGUMENTS --repo anthropics/claude-cookbooks --comment "Closing because..."
```